**Five sentences per chunk, one shared with the next**

To build pieces out of sentences for RAG (Retrieval Augmented Generation) on the Claude API, cut the text at whitespace that follows `.`, `!` or `?`, then join the sentences in groups. With groups of 5 and an overlap of 1, which are the defaults, the starting position advances 4 sentences each time. The overlap is optional. This is sentence-based chunking, implemented in Python by `chunk_by_sentence`:

```python
import re

def chunk_by_sentence(text, max_sentences_per_chunk=5, overlap_sentences=1):
    sentences = re.split(r"(?<=[.!?])\s+", text)
    chunks = []
    start_idx = 0
    while start_idx < len(sentences):
        end_idx = min(start_idx + max_sentences_per_chunk, len(sentences))
        current_chunk = sentences[start_idx:end_idx]
        chunks.append(" ".join(current_chunk))
        start_idx += max_sentences_per_chunk - overlap_sentences
        if start_idx < 0:
            start_idx = 0
    return chunks
```